The phones at two of Graham's four plumbing branches have gone quieter over the past weeks, and he cannot tell why. A single figure will not explain it, because the question takes several steps of looking and comparing.

The Windsor.ai for Local Business plugin, listed in the Claude marketplace, includes an agent called `local-business-analyst`, described as a local business analyst for Windsor.ai. It is meant for multi-step work, either on one local business or on every location of a brand or agency client. One stated use is diagnosing a drop in calls, direction requests or views. Graham's problem matches that use, since it concerns falling calls at some locations of one brand. He can put the question to `local-business-analyst` in Claude, for one branch or for all four.